**Must I spin up a fresh workspace for Enterprise Frontier Safeguards? I'd rather reuse one. Its retention says Legacy ZDR, if that matters.**

It matters a lot. On Claude Platform on AWS, an existing workspace on **Legacy ZDR** (Legacy Zero Data Retention) can't move to Enterprise Frontier Safeguards (EFS, in beta). The Claude Console marks the **Enterprise Frontier Safeguards** card **Ineligible** for that workspace, so you can't select it.

Create a new workspace and select the card during creation. Leave your traffic on the existing workspaces until you finish checking the setup. That check includes sending test requests with no sensitive data and waiting 10 minutes after the first new object appears under `slab/` or `safeguards-data/slab/` in your bucket.